**If I let sandboxed commands create user namespaces in Claude Code, my protected paths and denied credential files still stop a hostile command, don't they?**

Don't count on it. Once `sandbox.allowNestedUserNamespaces` is `true` (Linux and WSL2, Claude Code v2.1.305 or later), code from a sandboxed command can end up running outside the sandbox. From then on, none of the sandbox's restrictions should be trusted to stop a malicious command. That includes protected paths and the `credentials.files` entries that shield credential files from sandboxed commands.

A permission prompt may not save you either: in the sandbox's auto-allow mode, that malicious command can run without one. If your organization has a security team, ask them before enabling the key.